An agent does not have to choose between the platform's built-in tools and tools that you define. A code-review agent in Claude Managed Agents (beta) can have both, because `tools` in the TypeScript call `client.beta.agents.create()` is an array that holds both kinds. Your own tool is an entry with `type: "custom"`, and the built-in set is an entry with `type: "agent_toolset_20260401"`. Below, both web tools are off and the policy is `auto`, which can pause a call for approval; answer `deny` when nobody is watching the run.

```typescript
tools: [
  {
    type: "agent_toolset_20260401",
    default_config: { enabled: true, permission_policy: { type: "auto" } },
    configs: [
      { name: "web_fetch", enabled: false },
      { name: "web_search", enabled: false },
    ],
  },
  {
    type: "custom",
    name: "run_tests",
    description: "Run the test suite",
    input_schema: {
      type: "object",
      properties: {
        test_path: { type: "string", description: "Path to test file" },
      },
      required: ["test_path"],
    },
    permission_policy: { type: "auto" },
  },
],
```